Saying that an edit works is a claim that should have a test run behind it. One Anthropic repository, a starter kit for moving router-and-subagent systems toward one agent loop, makes that a written rule for Claude: no change to the kit is to be described as working until `python3 -m unittest discover tests` has been run. The rule appears under "Rules for changes to the kit" in the CLAUDE.md of the single agent loop kit.